No copies of a Workspace's transcripts or cases (Anthropic's safety findings about the transcripts) are made when no External Storage is set for them. The Anthropic Terraform provider's `anthropic_beta_workspaces` data source labels that state `internal`. When copies do go to an External Storage, the one identified by `external_storage_id`, the label is `external`. These two nested attributes belong to `transcripts_storage`, part of each item's `inference_data_privacy`.